# Test plan for a Claude API agent: cases beyond the happy path

The agent under test calls tools, caches its prompt, sometimes rewrites earlier turns and requests fast mode. Each area below lists cases to cover.

**Tools.** Tool use in the Claude API has three parts: the schema that defines a tool, the `tool_choice` options, and the handling of tool results. Write a case for each `tool_choice` option the agent sends and for each path that returns a result. If the agent adopts Claude Platform's async tools, draw further cases from the topics documented for them: making tool calls async, the async tool loop, handling async output safely, managing async calls, using async tools with other features, and async tool errors.

**Edited history.** Preserved thinking applies prefix checks to edits of earlier conversation turns. Run the rewrite path on every model the agent supports, because the set of checked edits and the result of a failed check both depend on the model. Two outcomes have to be handled, so include a test for each one.

**Caching.** Prompt caching is set with `cache_control` and has defined durations. Test a request sent after the duration has passed, a change that invalidates the cache, and several requests sent concurrently, since their timing has to be accounted for. If the agent pre-warms the cache, add a case for what pre-warming rejects.

**Fast mode.** Confirm the model is supported and whether that model requires a beta header. Fast mode has its own rate limits, access, pricing and platform availability. Check that no request includes something fast mode can't be combined with, exercise the documented fallback pattern, and run the caching cases again with fast mode on, because it interacts with prompt caching.